**Our team is picky about how pull requests are written up. Does Anthropic's Claude Code Level 1 workshop show how to get Claude Code to follow a house format?**

It does, and that is the subject of the first skill attendees write. In "Claude Code, Level 1: From Ticket to Pull Request", the step called "Write your first skill" has you teach Claude Code your team's pull request format. You then open the pull request with that skill, so it is used on the workshop's ticket during the session. The exercise reflects one of the habits Anthropic teaches there, which is to turn what you repeat into a skill.